A robotics startup runs code-testing agents whose sandboxes live on Google Kubernetes Engine (GKE). After upgrading the agent servers from 0.16.x, the infrastructure team also moved the cluster off GKE 1.35. Now a developer wants the old agent release back and wonders whether restoring the database backup would avoid any compatibility trouble.

It wouldn't. For self-hosted Claude Managed Agents with sandboxes on GKE, a return to 0.16.x or earlier is only appropriate while the cluster remains on GKE 1.35. The condition holds for both rollback methods: a redeploy, which runs the old release on the migrated database, and a restore, which brings back the backup.

Checking the cluster's GKE version therefore comes before picking a method. Since this startup's cluster has left 1.35, the team shouldn't go back to 0.16.x or any earlier release.